Omar's MCP lookup tool takes a text `id` and an integer `page`. He wants each test call to use a different user and a random page, and he needs the page to arrive as a real integer.

Placeholders in an MCP Inspector `--load` run handle both cases:

```bash
mcp-inspector --cli <server> --method tools/call --tool-name lookup \
  --tool-arg id=user-{{seq}} --tool-arg page={{rand:1-50}} --load --load-requests 1000
```

The type depends on how the placeholder sits in the value. A value that is exactly one numeric placeholder, like `page={{rand:1-50}}`, is sent as a number, so the integer-typed argument receives an integer from 1 to 50. A placeholder inside other text, like `user-{{seq}}`, yields a string, with `{{seq}}` replaced by the call's number in start order from `1`. The run makes 1,000 calls, each with a distinct id.